Yuki is writing a parser for an internal tool that shows a workspace's service accounts. Her first attempt treats the response body as a plain array and fails on the first line.

The Claude API's beta List Service Account Workspace Members endpoint, `GET /v1/organizations/workspaces/{workspace_id}/service_accounts`, returns an object with two fields. The `data` field is an array of `BetaServiceAccountWorkspaceMember` objects, which describe the memberships. The `next_page` field is a string or null: an opaque cursor for the next page, or null if there are no more results.

Yuki changes the parser to iterate over `data` and declares `next_page` as nullable. When it holds a string, her tool sends that string as the `page` query parameter on the next call. Every call needs an OAuth access token with the `org:admin` scope, since Admin API keys are not accepted.